**Writing a Go cleanup job for stale Claude Tag domain entries**

*Hey folks, I want to walk through a Bundle's allow and block rules, double-check each candidate, remove it and log what was removed. Which calls do I chain?*

Three requests cover it in the Claude Tag API (beta, Claude Enterprise organizations only), all under `https://api.anthropic.com/v1/organizations/claude_tag/bundles/{bundle_id}`:

1. `GET /domains` returns the Bundle's domain entries. The list is paginated, so read every page.
2. `GET /domains/{domain_id}` returns one entry for your double-check.
3. `DELETE /domains/{domain_id}` deletes the entry and returns its ID.

For the log line, the deleted ID arrives in `bundle_domain_id`. The Go SDK names that field `BundleDomainID`, as C# does. Java uses `bundleDomainId` and PHP uses `bundleDomainID`.